**I run a sales team and I'm not very technical. What could my sellers do with the Salesforce plugin for Claude?**

The plugin is called Salesforce in Claude, and it has 37 prebuilt sales skills. According to Anthropic's Salesforce case study, originally published Oct 26 2026, it lets sellers and agents do three things from within Claude: reason over the full revenue cycle, automate pipeline updates, and take governed action. It was the plugin that Claudeforce launched with. Claudeforce is the August 2026 deepening of the partnership between Salesforce and Anthropic, which brings Salesforce's data, workflows, business logic, and governance directly into Claude.